Amara's team at a retail chain uses Claude Platform on AWS. She needs a stored file's name and size, but the snippet that a colleague sent her targets `api.anthropic.com` with an API key, and what she has is a set of AWS credentials.

On Claude Platform on AWS, the beta files endpoint Get File Metadata (`GET /v1/files/{file_id}`) is called at a regional host, with the request signed by SigV4, the AWS request-signing scheme:

```bash
curl https://aws-external-anthropic.$AWS_REGION.api.aws/v1/files/$FILE_ID \
    -H 'anthropic-version: 2026-10-21' \
    --aws-sigv4 "aws:amz:$AWS_REGION:aws-external-anthropic" \
    --user "$AWS_ACCESS_KEY_ID:$AWS_SECRET_ACCESS_KEY" \
    -H "x-amz-security-token: $AWS_SESSION_TOKEN" \
    -H "anthropic-workspace-id: $ANTHROPIC_AWS_WORKSPACE_ID"
```

The region appears twice, in the hostname and in the `--aws-sigv4` string. Her access key ID and secret go in `--user`, and the session token goes in `x-amz-security-token`. The workspace ID is passed in the `anthropic-workspace-id` header.